On a team that makes invoicing software for tradespeople, one developer can start a certain Claude Code helper on her laptop while a colleague cannot find it. The helper writes code that checks which end customers qualify for zero data retention (ZDR).

It is a subcommand of the `claude-api` skill:

```text
/claude-api customer-zdr-eligibility
```

The colleague should check four conditions. The subcommand needs the latest version of Claude Code. It is unavailable when telemetry is off. It is unavailable when Claude Code runs through a cloud platform. It is also unavailable when Claude Code runs through a Claude apps gateway.

Any one of these accounts for the missing subcommand. With the latest Claude Code, telemetry on, and neither a cloud platform nor a gateway in the path, none of these restrictions applies.